**The life of a telemetry destination, told through its IAM actions**

A telemetry destination on Claude Platform on AWS is a place the organization exports telemetry to. Each stage of its life calls a route under `/v1/organizations/telemetry_destinations`, and each route needs an action in the `aws-external-anthropic` namespace.

The destination starts with `POST /v1/organizations/telemetry_destinations`, which `CreateAccountTelemetryDestination` authorizes. A test call, `POST /v1/organizations/telemetry_destinations/{id}/test`, needs `TestAccountTelemetryDestination`.

Once it exists, three actions cover inspection. `ListAccountTelemetryDestinations` permits `GET` on the collection. `GetAccountTelemetryDestination` permits `GET` on `/{id}`, and `ListAccountTelemetryDestinationWorkspaces` permits `GET` on `/{id}/workspaces`.

Edits go through `POST /v1/organizations/telemetry_destinations/{id}` under `UpdateAccountTelemetryDestination`. Changing which workspaces are covered depends on the destination's **Workspaces** option. If it is **All except**, the list is edited with that same update action. If it is **Selected**, `AddTelemetryDestinationWorkspace` and `RemoveTelemetryDestinationWorkspace` apply, and that is the only setting where they work.

At the end, `DELETE /v1/organizations/telemetry_destinations/{id}` requires `DeleteAccountTelemetryDestination`.

The create, test, read, update and delete actions are all account-scoped. A workspace ARN on them has no effect, so their statements use `Resource: "*"`. Creating and updating deserve the most care: one destination can export telemetry from every workspace in the organization, in every region, so those two actions belong only with principals trusted with all of that telemetry.

AWS CloudTrail classifies telemetry destination actions as Management events, its class for control-plane operations. Workspace, external key, compliance, and rate limit increase request actions fall in the same class, since all of them are organization-scoped control-plane operations.